When configuring how the Zoom Video SDK for Linux holds raw data in memory, a developer should always choose heap mode, according to the video-sdk/linux skill of the partner-built Zoom plugin in `anthropics/knowledge-work-plugins`. The rule covers video, share and audio raw data, each of which has its own field on `init_params`. All three fields take the same constant, `ZoomVideoSDKRawDataMemoryModeHeap`:

```cpp
init_params.videoRawDataMemoryMode = ZoomVideoSDKRawDataMemoryModeHeap;
init_params.shareRawDataMemoryMode = ZoomVideoSDKRawDataMemoryModeHeap;
init_params.audioRawDataMemoryMode = ZoomVideoSDKRawDataMemoryModeHeap;
```